Some data in a Claude Desktop export zip file, such as skills, plugins, and scheduled tasks, imports only if your Claude for Government organization allows that kind. To get blocked data, have an administrator allow it first. Then restart the app and repeat the import with the same zip file, choosing **Import as my own**. The message Claude Desktop gives for a blocked kind of data is "Not allowed by your organization".